**`agent.thread_message_sent`: sent by whom, to whom?**

The sender is the thread whose stream you are reading, and the recipient is named in the payload. Claude Managed Agents multiagent sessions (beta) give every agent its own thread with its own event stream, and `agent.thread_message_sent` records that this thread sent a message to another one. Its fields are `to_session_thread_id`, `to_agent_name` and `content`.

On the primary stream (the session-level stream, which shows the coordinator's trace), the sender is the coordinator, so the event is a task or a follow-up going out to an agent. If a coordinator asks a research agent to summarize a set of files, `to_agent_name` names that agent and `content` holds the request. On a subagent's own stream, the subagent is the sender.